Anthropic's "The founder's playbook: Building an AI-native startup" shares architecture, scope, and security practices that keep AI-generated MVP codebases from accruing technical debt. MVP is the second of the four startup stages the playbook covers. The playbook also offers a measurement framework for distinguishing genuine product-market fit from early hype.